**How to Clear an Initiation Report for Delivery**

These steps follow the quality control checklist of the initiating-coverage skill in the equity-research plugin of Anthropic's anthropics/financial-services repository. They apply to a DOCX initiation report and its XLS financial model.

**Step 1: Reconcile the two files.** The checklist marks cross-file consistency as critical. Revenue, EPS, margin percentages, valuation numbers, the price target and all projected years must match exactly. Verify this by spot checking 10-15 key numbers between the report and the model.

**Step 2: Proofread for accuracy.** Confirm that the ticker symbol and company name have no typos, that all dates are accurate and that all calculations are verified. Charts must match their text descriptions, and numbers need proper $ signs, % signs and commas.

**Step 3: Run the eight-item final check.**
1. Both the DOCX and XLS files exist.
2. The DOCX is 30-50 pages.
3. It embeds 25-35 actual PNG/JPG charts.
4. It includes 12-20 comprehensive tables.
5. It runs 10,000-15,000 words.
6. You have tested 3-5 hyperlinks and all of them work.
7. Ten spot-checked numbers match between the DOCX and XLS.
8. Page 1 carries the "INITIATING COVERAGE" header.

Should any item fail, do not deliver. Go back and fix it.

**Step 4: Record the actual counts.** The checklist's last part, Actual Count Verification, has you fill in the report's page, chart, table and word counts, each of which must fall within its range. Add the model's tab count, which should be 15+, and its number of historical and projected years. If any count is below the minimum, stop and add content before delivery.